Restoring from a backup can be requested in Claude Code with the words "Create a new database from the most recent backup", and viewing records with "Open Prisma Studio and show me the data in my users table". For provisioning, the sample wording is "Set up this project with a new database in us-east-1"; for schema work, it is "Check my migration status and create a new user preferences table". These natural language prompts for Postgres databases come from the marketplace listing of the Prisma plugin, and they apply after the plugin is installed.